**How to run and manage store-backed sessions in the Python Claude Agent SDK**

These steps assume `my_store` is a `SessionStore` adapter, an object whose `append` and `load` methods write and read session transcripts in your backend.

**1. Point `query()` at the store.** Set `session_store` in `ClaudeAgentOptions` and use those options for the query:

```python
options = ClaudeAgentOptions(session_store=my_store)
```

The TypeScript SDK also accepts a store in its `startup()` function. The Python SDK has no counterpart to `startup()`.

**2. Read sessions with the store-backed functions.** Each one takes the store as an argument:

- `list_sessions_from_store()`
- `get_session_info_from_store()`
- `get_session_messages_from_store()`
- `list_subagents_from_store()`
- `get_subagent_messages_from_store()`

Avoid the standalone functions such as `list_sessions()` for this purpose, since they read local session files and not the store.

**3. Rename, tag, delete, or fork through the store.** These functions also take the store as an argument:

- `rename_session_via_store()`
- `tag_session_via_store()`
- `delete_session_via_store()`
- `fork_session_via_store()`

**4. Arrange retention yourself.** Nothing is removed from the store automatically, because the Claude Agent SDK never deletes from it on its own. Retention belongs to the adapter. Configure your backend's expiry or lifecycle mechanism, or run cleanup on a schedule, in line with your compliance requirements.